Twelve commits and two pull requests in a Claude Code Analytics API record describe work that went through Claude Code's built-in commit and PR functionality on the reported day. The git commit count is found in `commits_by_claude_code`, and the pull request count is found in `pull_requests_by_claude_code`, both nested in the record's `core_metrics` object. A user or API key can have several records on one day, so a daily figure for either metric is the sum over that actor's records.